**`Authorization: Bearer` on a self-hosted Claude Managed Agents server**

The `Authorization` header carries an OpenID Connect (OIDC) token to a self-hosted Claude Managed Agents server that has single sign-on configured:

```
Authorization: Bearer <token>
```

It works on any route that accepts the server API key, the server's shared key. Each request authenticated by a token produces a log record with `auth=oidc`, the `name` of the issuer entry, and the caller's subject as `sub=`.